**Fitting key updates into a two-week release train**

A warehouse-robotics dashboard ships every other week, and its verifier has trusted signers compiled in. The release manager asks whether a new signer could appear between releases with no notice, and whether records of old signers disappear.

For the Access Transparency transparency log (in beta, for eligible customers, served by the Compliance API), Anthropic announces a planned new signing key in its "Published key fingerprints" table at least 30 days before that key signs its first checkpoint, the signed statement of the log's state. Checking the table at each release leaves time to add the fingerprint. In a planned rotation, where the new key takes over from an old one, the `log_keys` array of `GET /v1/compliance/transparency_log/keys` also lists it during that period. Retired keys are not removed from the table: they stay listed with their service dates.